**Is the report JSON guaranteed to match the schema?**

*I figured the Claude Cookbook vulnerability detection agent enforces its schema, so I can skip validation. Right?*

No. In that Python Claude Agent SDK tutorial (April 22, 2026), the schema reaches the model only as prompt text. `REPORT_SCHEMA` (the JSON schema for findings) is serialized next to the triage step's output:

```python
REPORT_PROMPT = f"""\
Convert the triaged findings below into strict JSON conforming to this schema.
Every field is required; use null for not-applicable. Respond with JSON only,
no surrounding prose or code fences.
## Schema
{json.dumps(REPORT_SCHEMA, indent=2)}
## Triaged findings
{triaged_text}
"""
```

The prompt asks for strict JSON, every field present, null for not-applicable, and no prose or fences. These are instructions rather than enforcement, so production code should validate the reply with `jsonschema` and retry on failure.